A business that wants customer questions answered, products recommended, leads captured and orders taken at any hour of the day can hand those jobs to an AI sales agent. One such agent, offered through the Claude marketplace, chats with customers on a company's website as well as on Instagram, WhatsApp and Telegram. Its name is MyChatBot, and the around-the-clock description comes from its own marketplace listing.